How far above the quality floor must a cheaper Claude model and effort pairing score before it replaces the current configuration? The question has no answer until the eval's run-to-run variation is known. A team gets that value by rerunning its incumbent setup several times, or by calculating pass@k from existing results files, and it does so before the cost search starts. This value is the noise bar, and the floor margin and promotion rule both depend on it.